The team behind a hotel booking site already follows its PHP requests on an observability platform, where database and payment calls appear as timed steps. Calls to Claude, which draft replies to guest questions, are missing from that picture. A developer has begun wrapping each call in hand-written start and stop timers.

The Anthropic PHP SDK supports OpenTelemetry tracing, which covers this need. Once the application registers an OpenTelemetry tracer provider, the SDK emits a span, the trace record of one operation, for each request it sends to the Claude API. The condition is the registered provider: that step belongs to the application.

So the developer registers a tracer provider in the booking app and arranges for the spans to be sent to the team's observability platform. Anthropic's guide "Set up OpenTelemetry with the Anthropic SDK" covers delivering the spans there.